For Slack exports, meeting notes and screenshots to count equally when Claude assembles a design spec, keep them together in one place. In Claude Cowork that means collecting them in a single folder on your machine, for example Design / Checkout-Redesign holding slack-export-checkout.txt, kickoff-notes.docx and current-flow-screens.png, and pointing Claude at it. This is the working folder: Claude takes its input from there, and the finished spec lands there too.